**Adding references to research answers: do I need my own search backend?**

*I assumed I'd wire up a search engine myself and build the references by hand. Python SDK.*

Claude Platform's web search tool handles both jobs: it searches the web and cites the results. The API runs it for you, so you send no `tool_result` for it.

```python
client = anthropic.Anthropic()

response = client.messages.create(
    model="claude-opus-5-6",
    max_tokens=4096,
    messages=[{"role": "user", "content": "Summarize recent battery recycling research"}],
    tools=[{"type": "web_search_20250305", "name": "web_search", "max_uses": 10}],
)
```

On a long-running turn the response may end with `stop_reason` set to `pause_turn`. Continue by sending a new request with your original message, the paused content as the assistant message, and the same tools.